The error messages from `validate_document`, the rule validator in the Claude Cookbook's Python content moderation pipeline ("Content policy enforcement with Claude"), have two parts. They open with the location of the problem, such as `bad1.when` for the `when` condition of rule `bad1`, and they end with the list of valid options. During a live compile of a policy into JSON rules, these exact strings are sent back to Claude so that it can fix them. The option lists are shortened here:

```
bad1.when: unknown field 'creative_has_disclamer' (available: [...])
bad2.when: 'liquor' not in enum for 'ad_category': [...]
```